**I set `permissionMode` in my subagent's frontmatter, so it follows its own rules when Claude Code is in auto mode, doesn't it?**

No, auto mode ignores any `permissionMode` in the subagent's frontmatter. When Claude starts a subagent with the Agent tool, the classifier (the model that reviews actions for you) checks it at three points:

1. **Before it starts**: the delegated task description is evaluated, so a dangerous-looking task is blocked at spawn time.
2. **While it runs**: each action goes through the same decision order as in the parent session, with the same block and allow rules.
3. **When it finishes**: the classifier reviews its work and final report before the parent reads the report. This check doesn't cover agent team teammates.